**Connect storage in the Claude Console**

**Connect storage** is the Claude Console button that starts connecting a Google Cloud bucket for Enterprise Frontier Safeguards (EFS), which is in beta. To find it, open the Data retention page and select **Organization** at the top. Click it while you're in the Anthropic organization whose workspaces will use the bucket. On Claude Platform, select **Google Cloud Storage** as the provider. Contact your Anthropic account team if the button is missing or unavailable, or if **Google Cloud Storage** shows **Not available yet**.